**Knowing what to confirm in a legal draft**

Before a memo goes to someone who will depend on it, the reviewer has to separate what came from a research source and what Claude supplied from model knowledge only. A `[verify]` flag marks the second kind, and each citation is labeled with its originating research source. In Claude Cowork this behavior comes from the drafting skills of the Litigation Legal plugin, such as `/brief-section-drafter`.